**The app I'm evaluating has file access. Does that affect my results page?**

*My Claude API app can read files on the machine, including the flow directory where the hillclimb output and my custom HTML results page live. I was about to add an "expected" column.*

Leave that column out. When the app under test can read the flow directory, expected answers stay off the extra results page entirely. If the app has no such access, the normal layout applies: wherever a grade is shown, what the case expects goes beside it. Even then the held-out rule still holds. It limits what the page may show about test-split cases, since the session proposing changes must not see held-out content.